**Questions and Answers About Skills in the Claude Apps**

*Do I need a particular plan to use Skills?*
No. Skills, which are folders of instructions, scripts, and resources that Claude loads for specialized tasks, are offered on all plans. Code execution and file creation has to be enabled, because Skills run in Claude's secure sandboxed computing environment.

*I asked for a slide deck and got an artifact instead of a file. Why?*
When a Skill creates a document, the output is a file to download, and you can save it to your computer or directly to Google Drive. If Claude Slides and Claude Docs are turned on for you, a request for a deck or a document can produce an artifact instead. You continue working on the artifact with Claude and export it once you are finished.

*Someone sent me a custom Skill. Can I just install it?*
Check it first. Skills can contain executable code, so install custom ones only from sources you trust. When a Skill comes from an external source, review what is inside it before use so that you understand what it does.

*Should my research documents go in a Skill or a project?*
They belong in a project. A project stores reference materials such as specs, meeting notes, and research documents, and Claude draws on them in every conversation within that project. A Skill captures how to carry out a task, including its steps, their order, and the methodology. Use a Skill when you have a repeatable workflow that Claude should run consistently.